A consultant often works from a borrowed computer where he can't install software, but his main projects sit in folders on his own machine at home. He asks whether an installation is required to hand tasks to Claude.

It is not. Claude Cowork runs on web and mobile, so the desktop app is optional, and the web version or his phone will serve while he is away.

The desktop app adds what web and mobile can't reach: the folders and applications on his own computer. Anthropic's advice is to start with the desktop app if that is where the work lives. For his home projects, he should download the desktop app on that machine and choose the folders Claude may work in.